A working test of a Sign in with Claude OAuth app (beta) shows two signs: your app's name appears when Claude asks the user to approve the sign-in, and the response to the token request includes an `id_token`. To produce them, go through sign-in with an account that belongs to a test user, since a new app accepts nobody else. The app's creator qualifies, as does anyone added under **Test users** in the Claude Console.